**The Helm install succeeded: what comes next?**

Installing the tunnel stack on Kubernetes with the Anthropic Helm chart leaves one more step before the MCP servers behind the tunnel get used. Each server still needs attaching to the Claude Platform surface that will use it, and there are two choices: a Managed Agent or the Messages API. Anthropic's sample server, for instance, is reached at `https://echo.<your-tunnel-domain>/mcp` in either case. The feature that provides this path is MCP tunnels, which on Claude Platform is a research preview. Access has to be requested at https://claude.com/form/mcp-tunnels.